**Which settings key decides whether Claude Code reads `AGENTS.md` files? I searched for a top-level key with that name and came up empty.**

You're looking for the **Project instructions** setting, which belongs to a built-in plugin. Built-in plugins keep their options under the same `pluginConfigs` key as other plugins, with an `@builtin` suffix on the plugin ID. The full path for this one is:

```
pluginConfigs["cc-plugin-agents-md@builtin"].options.instructionFiles
```

That means the plugin ID is `cc-plugin-agents-md@builtin` and the option is `instructionFiles`. Before Claude Code v2.1.285 the ID was `agents-md@builtin`, and later versions read an entry under either one. Keep in mind that `pluginConfigs` applies from user or managed settings only, so an entry in project or local settings is ignored.